**Human review of conversations retained under the covered-model policy**

Under Anthropic's covered-model retention policy, which keeps prompts and outputs of Mythos-class and other designated models for 30 days, no Anthropic personnel can read retained conversations by default. Human review can occur only through a controlled access path, for example when automated trust and safety systems flag content for potential harm. A small set of approved reviewers are the only people who can perform these reviews. Every instance of access is recorded in a tamper-proof log that reviewers cannot suppress or modify.